When preparing a plugin or skill for upload to Cowork, include the actual files wherever you would have used a symbolic link, since links get refused or left out. Once the package is ready, no marketplace is needed to install it. Go to the **Plugins** page under **Customize**, choose the upload option, and pick the plugin package.